Which Claude model do most workloads begin on? It is the one designed for long-running agentic coding and knowledge work. The same model is suggested when the need is complex agentic coding or enterprise work, whether that takes the form of computer use, a vision-heavy workflow, complex systems engineering, refactoring at large scale, or a multihour autonomous coding agent. On Claude Platform that model is Claude Opus 5.6, identified as `claude-opus-5-6`.